A backend team lead gets automated reviews full of general remarks like "improve error handling". Nobody can tell which file is meant or which run a reply belongs to.

The first-run prompt in the Claude Cookbook recipe "Build a scheduled repository reviewer" (Python Claude Agent SDK) solves both problems. It embeds a unique id that the agent must echo as `review_id`. It asks only for correctness or security problems tied to a specific file and function, each with a short summary and an id such as F1. It also defines the verdict: "concerns" with at least one finding, "ok" for a clean repository.

```python
import uuid
FIRST_REVIEW_ID = f"review-{uuid.uuid4().hex[:8]}"
FIRST_PROMPT = (
    f"Scheduled review {FIRST_REVIEW_ID} of the repository in the current "
    "directory. "
    "Read the source files and report correctness or security problems you can "
    "point at a specific file and function. Give each finding a summary of "
    "one or two sentences and an id of the form "
    'F1, F2, and so on. Use the verdict "concerns" when you report at least one '
    'finding and "ok" when the repository looks clean. Echo '
    f"{FIRST_REVIEW_ID} back as review_id."
)
```